Lena leads operations at a small fintech startup and assumes that once her team links Claude to its internal MCP (Model Context Protocol) servers, Anthropic will handle all the security. She asks her engineer what, if anything, is left for them.

Under the shared responsibility model of MCP Tunnels (private beta), five duties fall to the customer. Her team must follow Anthropic's guidance, including any guidance issued later. It must secure the tunnel token and the TLS private keys. It must configure its MCP servers to use OAuth authentication as the MCP spec describes. It must limit access to the MCP Gateway hosts, where the Anthropic-provided gateway runs, and to the MCP servers, so that only appropriate personnel can reach them. Finally, it must notify Anthropic if it suspects the system has been compromised.